**What comes back after setting up a Slack channel for Claude Tag?**

The beta Claude API endpoint `POST /v1/organizations/claude_tag/slack_channels` returns a `BetaClaudeTagSlackChannel` object whose `type` is `"slack_channel"`. Its fields include `id`, the channel's identifier; `created_at`, the time the channel was set up by whichever route; `slack`, Slack's own identifiers for the channel; `settings`; and `sources`. The last two are read together. `settings` holds what the channel itself stores or, with `include_inherited`, what applies in the channel. `sources` names, for each setting, the settings level that its value in `settings` comes from.